Claude's first due-diligence memo is a starting point rather than the deliverable, and its valuation should be pushed on through follow-up prompts. One stress test reads: "Rerun the scenario summary with a higher discount rate and a lower probability of success. Which scenario boundaries move the most, and at what inputs does the mid-range case stop holding?" The scenario ranges shift with the discount rate, probability weights and dilution assumptions, so these are the inputs worth challenging.